# Worked Example: Reading the Rivet SDK Sample `.env`

The Rivet SDK skill of the partner-built Zoom plugin for Claude (anthropics/knowledge-work-plugins on GitHub) defines a standard set of `RIVET_`-prefixed environment keys, split into core keys and port keys. Its reference includes this sample file:

```env
RIVET_CLIENT_ID="..."
RIVET_CLIENT_SECRET="..."
RIVET_WEBHOOK_SECRET_TOKEN="..."
RIVET_ACCOUNT_ID="..."
RIVET_REDIRECT_URI="http://YOUR_DEV_HOST:4002"
RIVET_STATE_STORE_SECRET="replace-me"
RIVET_CHATBOT_PORT=4001
RIVET_TEAMCHAT_PORT=4002
```

The first six lines are the core keys, and the last two are port keys.

Look at the ports first. The sample gives the Chatbot module port 4001 and the Team Chat module port 4002. These are multi-module keys: when an integration runs several modules, each has a port key of its own. Five more exist beyond the two shown: `RIVET_USERS_PORT` for Users, `RIVET_MEETINGS_PORT` for Meetings, `RIVET_PHONE_PORT` for Phone, `RIVET_ACCOUNTS_PORT` for Accounts and `RIVET_VIDEOSDK_PORT` for Video SDK.

`RIVET_PORT` does not appear in the sample. That key is optional and serves the single-module case, where it sets the HTTP receiver port; its default is often 8080.

The core lines cover more than one authorization model at once. `RIVET_ACCOUNT_ID`, the account ID for Server-to-Server OAuth module clients, is needed only for S2S, while `RIVET_REDIRECT_URI` and `RIVET_STATE_STORE_SECRET` are needed only for User OAuth. The `"replace-me"` value marks the state store signing secret, which the developer generates and keeps in a secret manager.